Results cited from the mathematical literature are quoted from memory, and the write-up as a whole is the model's own account, so readers are warned to treat it critically. Anthropic gives this warning in the README of its math-proof plugin for Claude Code, where the example commands use `claude-opus-5-5`. It covers the final `proof.md`, no matter whether `/math-proof:solo` or the multi-agent `/math-proof:siege` produced it.